Omar is wiring Claude Code into an automated pipeline that runs overnight. Nobody is present to type `/login`, and his current habit of signing in by hand on each runner doesn't scale.

`CLAUDE_CODE_OAUTH_TOKEN` is the alternative to `/login` for SDK and automated environments. It holds an OAuth access token for claude.ai authentication, which Omar generates with `claude setup-token` and then exports where the job runs:

```bash
claude setup-token
export CLAUDE_CODE_OAUTH_TOKEN="your-access-token"
claude
```

Two rules affect where he puts it. The token takes precedence over keychain-stored credentials, so on a machine with an earlier stored login, Claude Code uses the variable. It is also ignored in project and local settings, so adding it to the repository's settings file does nothing.